Ingrid runs a one-person copywriting business. She asked Claude for a styled invoice dashboard with little trend charts and filters, and what appears in the chat looks like plain rows and columns. She is about to type a complaint that her instructions were ignored.

Before doing that, she should download the spreadsheet and open it. Claude's chat preview of a spreadsheet it has created shows only the basic data structure, enough to give a sense of the content. The formatting, the typography, the frozen headers (column titles that stay in place during scrolling), the clickable filters on each column and the small trend charts appear only once the file is open. The actual file holds all the functionality, so it is the version Ingrid should check against her request.